### Reading a `policyHelper` failure message

When a `policyHelper` executable, which computes Claude Code's managed settings, fails at startup, the printed reason depends on how it failed. After a non-zero exit, the reason includes the helper's stderr, or its stdout if stderr is empty. After a timeout, the reason names the `timeoutMs` limit and contains none of the helper's output. Running Claude Code with `--debug` writes the helper's stderr from every run to the debug log.